**Google managed vs. Anthropic managed Claude: is fine-grained tool streaming a deciding factor?**

It isn't, because the two match on this point. Claude Models on Google Cloud (Google managed) and Claude Models on Google Cloud (Anthropic managed) both support fine-grained tool streaming through the Messages API, with status Available for all models. The feature streams a tool's input to your client while Claude generates it, with no server-side buffering or JSON validation, which shortens the wait for the first fragment of a large parameter such as a block of code. On either offering, set `eager_input_streaming` to `true` on the user-defined tool, enable streaming, and handle the possibility that the accumulated input isn't valid JSON.